`claude plugin install` is the Claude Code shell command that installs a plugin from one of your marketplaces. The alias `i` can replace `install`.

```bash
claude plugin install <plugin> [options]
```

Its `-s` or `--scope <scope>` flag sets the installation scope, meaning the settings file the command writes to. The accepted values are `user`, `project`, and `local`, and the default is `user`.